**Our member-invite script authenticates with an API key and kept running fine after January 7, 2027. I assume our Claude Console organization has nothing to review?**

There is something to review. On January 7, 2027, API keys by default stopped being able to perform sensitive actions, such as inviting members, in Claude Console organizations. So that existing scripts would keep working, Anthropic switched on a setting that lets API keys perform sensitive actions for most organizations whose keys had recently performed them. That is probably why your script still runs. The setting reaches further than invitations: it also lets API keys manage admins. Ask an admin to check it. For sensitive actions, the recommended credential is an access token.